**Required headers besides authentication on the Claude API**

*I'm hand-building my first HTTP request to Claude and have the credential sorted. Is anything else compulsory in the headers?*

Two more headers are required on direct HTTP requests that call Claude through the Claude API. `anthropic-version` states the API version, for example `2026-10-21`, and `content-type` must be `application/json`. Together with the credential, the set looks like this:

```
Authorization: Bearer <token>
anthropic-version: 2026-10-21
content-type: application/json
```

If your credential is a Developer API key scoped to the organization, add `anthropic-workspace-id` too. Anthropic's client SDKs fill in the authentication, version and content-type headers automatically, so you write those three by hand only for direct requests.